Kwame runs the IT help desk, and three developers have sent him screenshots. Each tried to attach an outside tool to claude.ai from the terminal on a company laptop, and each was blocked with different wording.

All three ran `claude mcp add --web` in Claude Code, which adds a remote MCP (Model Context Protocol) server to a claude.ai account as a connector. Organization policy can stop that command, and the message shows where the request should go:

- `Your organization manages this computer's MCP servers`: the developer asks the administrator to add the server to the managed configuration.
- `Your MCP settings or your organization's policy don't allow`: the developer checks `deniedMcpServers` and `allowedMcpServers`, or asks the administrator.
- `turned off by your organization's connector settings`: the developer asks an Owner for access to the connector.

Kwame sends the third ticket to an Owner and the first to the administrator.